**Which role and version a gateway needs for Anthropic-managed Claude on Google Cloud**

Whatever identity a Claude apps gateway's Google credentials resolve to must hold `roles/claude.user`, granted on the Google Cloud project where Claude Models on Google Cloud (Anthropic managed) has already been set up. The gateway replicas must also be running Claude Code v2.1.307 or a later release. With the version, the project setup and the role grant finished, an administrator can add the entry to the `upstreams` list of `gateway.yaml`, which says where inference goes. That entry uses `provider: anthropicGoogleCloud`.